**Q: Our finance team uses Sequence for billing. I spotted something for it in the Claude marketplace. What does it actually do?**

That is the Sequence connector, which the Claude marketplace describes as "Billing, invoicing, and revenue data tools for Sequence." Once it is added to Claude, Claude can work with your Sequence billing and revenue data. The stated purpose is to let you answer revenue and billing questions in plain language instead of navigating dashboards and exports. For example, rather than exporting invoices and sorting through them, you could ask Claude which invoices are overdue, or how a particular customer is billed. The connector covers customers, invoices, billing setup, credit notes and revenue reporting.